# Questions and Answers: What Artifacts Can Reach in Claude Desktop on 3P

Four boolean managed-configuration keys in Claude Desktop on 3P (third-party mode) decide what an artifact can reach beyond its own page. Live artifacts, mentioned below, are interactive pages saved on users' computers.

**Can an artifact send requests to Claude?**
`artifactsClaudeEnabled` ("Allow Claude in artifacts", since version 19.9903.0) permits it. On a device, its scope is all live artifacts plus any other artifact whose page asks Claude itself.

**Can it call a user's connectors?**
`artifactsConnectorsEnabled` ("Allow artifact connectors", since version 19.9903.0) permits that, and on a device it covers all live artifacts.

**Does turning off those two keys stop live artifacts?**
No. The artifact still opens, and only its requests to Claude or its connector calls fail. `liveArtifactsEnabled` stops live artifacts altogether.

**What about the camera and microphone?**
`artifactsDeviceAccessEnabled` ("Allow artifacts to use devices", since version 20.3155.0) lets artifacts ask each person for access. Motion access can also be requested in a browser. On a device the key covers live artifacts. An artifact may save its capture or send it to Claude or to others who have it open.

**Which videos can play?**
`artifactsEmbeddedVideosEnabled` (since version 20.3155.0) covers YouTube, Vimeo, Loom, and Google Drive, and every player loads straight from its site. It is on unless set to `false`; in Claude for Government it is off unless `true`. When it is off, a slide links to the video. Where Claude runs on people's computers, `disableNonessentialServices` turns videos off as well, and an organization under HIPAA gets none.

**Which hosts must a firewall allow for video?**
Allow `www.youtube-nocookie.com`, `player.vimeo.com`, `www.loom.com`, and `drive.google.com`, along with the hosts that serve their videos.